**App roles through `groups_claim: roles`, and the alternative**

`groups_claim: roles` tells a self-hosted Claude Managed Agents server to read Microsoft Entra ID app roles in place of groups. It goes in the issuer entry, and app roles must be assigned to people in Entra ID:

```yaml
groups_claim: roles
```

The setting addresses an Entra ID behavior: a person who belongs to many groups receives a token with no `groups` claim and matches no `roles` entry. The other remedy is to have Entra ID emit only the groups assigned to the application.